**Q: Meridian Connector for Xero: any tools for journals, fixed assets or tracking?**

It has tools named for all three. The listing for Meridian Connector for Xero in the Claude plugin marketplace shows `create-manual-journal` and `delete-manual-journal` for manual journals. Fixed assets have `create-fixed-asset` and `create-fixed-asset-type`, while tracking has `create-tracking-category` and `create-tracking-options`. Two more ledger tools, `create-account` and `create-bank-transaction`, are also listed. The connector lets an accounting team delegate work to Meridian Starter from Claude or Cowork, and the firm decides for each authorized Xero client whether ledger access is read-only or read-write.